An analyst at a consulting firm is preparing a briefing for a department store client. Her opening slide has to explain why executives in this sector feel squeezed, and she wants a short list of causes that she can attribute to a named publication.

Anthropic's The Enterprise AI Transformation Guide for Retail opens with such a list. It says that retail leaders face intense pressure, and it names three causes. One is razor-thin margins. Another is that Amazon and digital-native brands are elevating customer experience expectations. The last is customers themselves, who demand "instant gratification with personalized service."

She can put the three pressures on the slide and credit them to Anthropic as its description of the retail market. The guide follows this diagnosis with a structured approach built on a foundation, strategic pilots and scaling what works.